A finance lecturer wants to show students how a valuation multiple can rest on what analysts expect a company to earn over the coming year. The S&P Global plugin's `earnings-preview-single` skill (anthropics/financial-services) builds that figure from quarterly estimates. For the company and each peer, it has Claude call `get_consensus_estimates_from_identifiers` with `period_type="quarterly"` and `num_periods_forward=4`:

```
get_consensus_estimates_from_identifiers(identifier='D',period_type='quarterly',num_periods_forward=4)
```

The call returns consensus mean EPS estimates for the next 4 quarters. Summing them gives NTM (Next Twelve Months) EPS. In the skill's sample rows for ticker D, the four estimates are 0.88, 0.72, 0.91 and 1.05, which add to 3.56. The skill specifies this sum of four quarterly estimates and rules out using a single annual figure. It also requires the label NTM, never "forward".